Two attempts, two nearly identical failures: a developer wiring up a car rental counter's upgrade suggestions tried both known ways to stop Claude from reasoning first. The first request to the Claude API used the thinking type `"disabled"` and got this 400 error:

```text
"thinking.type.disabled" is not supported for this model. Use "thinking.type.adaptive" and to minimize thinking, set "output_config.effort" to "low".
```

The second request used `"between_tools"` and got the same message with that name in it.

This pair of responses identifies a model that always thinks; Claude Sonnet 5.6 is one such model. It rejects both off settings and names whichever type was sent. The developer can leave out `thinking` and lower effort, with `"low"` as the level the message suggests, or can choose a model that is able to turn off thinking.